**Can Claude see slides from my meetings via Granola, or only text?**

It can see slides if Granola's Snapshots feature is turned on. With Snapshots enabled, the Granola plugin lets Claude see the slides, charts and designs shared in your meetings, in addition to notes, AI summaries and transcripts (transcripts need a Business or Enterprise plan). One of the sample prompts in the Claude Marketplace listing asks about this kind of material: "What was on the roadmap slide in Tuesday's planning meeting?" The listing ties this visual access to the Snapshots setting, so check that it is on before asking about a chart or a design.